**Handling a refresh response that isn't JSON**

A failed token refresh for a Linked billing customer can come back with a body that can't be parsed, or with JSON that's a list or string instead of an object. Anthropic's Python sample for the Claude Platform OAuth beta still needs to test two things: whether a `503` carries `"type": "error"`, and whether the error is `invalid_grant`. Both tests simply come out false on such a body, because it's converted to `{}` first. The conversion, which catches `ValueError` from `response.json()`, happens in `error_body()`.

```python
error_body(response).get("type") == "error"
error_body(response).get("error") == "invalid_grant"
```